Refusing a returning user is the app's own job when it offers signing in with Claude (beta): it blocks the `sub` value from that user's ID token claims. Ending the lasting link to the user's Claude account won't achieve this, because the `sub` is unchanged and the person can still sign in. If they do so and approve offline access, a brand-new link is made, which is the only way to restore one. Ending the link is called unlinking the sign-in connection.